**Decision guide: views, lists, notes, or tasks in item**

item is a Claude marketplace listing on claude.com that lets Claude search, analyze, and act on CRM (customer relationship management) data. Its users can browse, summarize, update, and analyze customer data directly from Claude. The guide below matches common needs to item's listed tools, going by the tool names.

*The need concerns a saved view.* Two tools apply. `list_views` is the name that matches seeing which views exist, and `execute_view` is the name that matches running one.

*The need concerns a list.* For looking at lists, the matching names are `list_lists` and `get_list`. Starting a new list points to `create_list`. Changing what a list holds points to `add_to_list` or `remove_from_list`.

*The need concerns a note.* Writing a new note corresponds to `create_note`, revising one corresponds to `edit_note`, and finding earlier notes corresponds to `search_notes`.

*The need concerns a task.* item lists four task tools. `search_tasks` fits looking for tasks, `create_task` fits adding one, `update_task` fits changing one, and `delete_task` fits removing one.

A request can span groups. Someone who wants to run a saved view, record a note, and add a task would be touching three groups, whose matching tool names are `execute_view`, `create_note`, and `create_task`.